**Picked a monthly cap when we launched Claude Tag and now it's too low. Where do I raise it?**

Change the Claude Tag spend limit at `claude.ai/admin-settings/usage/claude-tag`. That is a different address from the main Claude Tag admin page.

The spend limit caps how much of your organization's usage balance Claude Tag can use each month. Claude's work in Slack channels draws from that balance, not from individual seats. One-to-one direct messages from members who have connected a Claude account run on the member's own claude.ai account and aren't capped by the limit. The same address is where you set a first limit if your setup included the **Buy usage credits** step, because the launch step then has no spend limit picker.